`CodeExecutionTool20260521` and `CodeExecutionTool20260120` are two code execution tool classes in the Anthropic C# SDK for the Claude API, told apart by the date at the end of the name. They are paired with different features: the `20260521` class goes with Agent Skills, and the `20260120` class goes with programmatic tool calling. Both features are non-beta and are called through `client.Messages.*`, which uses the types in the namespace below.

```csharp
using Anthropic.Models.Messages; // CodeExecutionTool20260521, CodeExecutionTool20260120
```